**My iMessage plugin config has `"groups": {}`. That means the assistant stays out of group chats, correct?**

Correct. In the `access.json` of the iMessage plugin for Claude Code, an empty `groups` object means the assistant is DM-only: it handles direct messages and joins no group chats.

The `groups` object lists the group chats that the assistant participates in. Each key is a chat GUID, the identifier of a conversation, in the form `iMessage;+;chat…`. Each entry holds two settings, `requireMention` and `allowFrom`:

```jsonc
"groups": {
  "iMessage;+;chat123456789012345678": {
    "requireMention": true,
    "allowFrom": []
  }
},
```

Messages.app does not display GUIDs. You can get one from the `chat_id` field in `chat_messages` tool output.